**The log line `a key is written twice` and the merge that clears it**

`a key is written twice` points at the settings file of a self-hosted Claude Managed Agents server. The file contains two sections that share one name, and the server records the problem in its log. To fix it, find both sections, move their contents into a single section under that name, and remove the leftover one. Restart the server once the file has been merged.